**Getting faster responses on a self-hosted runner or Anthropic-managed infrastructure**

A developer who runs Claude Code in the cloud can get lower latency whether the session lives on Anthropic's managed infrastructure or on a self-hosted runner using the Anthropic API. The environment must have version v2.1.271 of Claude Code or a newer one, and the account must have the feature available. Nothing is waived in the cloud: conditions like Owner enablement for Team and Enterprise organizations hold there too. The feature in question is fast mode, billed at a higher cost per token.